**Plugin subagents in Claude Code**

Plugin subagents are subagents supplied by the plugins you have installed in Claude Code. They load automatically, next to the custom subagents you defined yourself. In the @-mention typeahead, each one is listed under its scoped name, an identifier that includes the plugin's name, such as `my-plugin:reviewer`. A subagent in Claude Code is a specialized assistant that works on a delegated task in its own context window.